**One beta header, different model lists**

A beta header on Claude Platform gives a request early access to an experimental feature or a new model capability, before that feature joins the standard API. Resumable Messages work this way. The feature lets a single assistant turn span several Messages API requests: a long response pauses, returns a resumption token, and finishes in a later request. It is in beta, and it has exactly one required beta header:

```
anthropic-beta: resumption-2026-10-08
```

The model also has to be listed for the feature on the platform that serves the request, and a cloud platform might support fewer models than the Claude API. Two platforms show how far the lists diverge.

Claude Platform on AWS lists eleven models for the beta on the Messages API:

* Claude Fable 5.2, Claude Fable 5.1 and Claude Fable 5
* Claude Opus 5.6, Claude Opus 5.5, Claude Opus 5 and Claude Opus 4.8
* Claude Sonnet 5.6, Claude Sonnet 5.5 and Claude Sonnet 5
* Claude Haiku 5.5

No Claude Mythos model is among them.

Microsoft Foundry (hosted on Azure) lists seven:

* Claude Opus 5.5, Claude Opus 5 and Claude Opus 4.8
* Claude Sonnet 5.6, Claude Sonnet 5.5 and Claude Sonnet 5
* Claude Haiku 5.5

That is fewer than Claude Platform on AWS, Amazon Bedrock or Amazon Bedrock (bedrock-runtime) offers. All seven also appear on the Claude Platform on AWS list, which adds the three Claude Fable versions and Claude Opus 5.6. A request for Claude Sonnet 5.6 is therefore covered on both platforms, and a request for Claude Fable 5.2 is covered only on Claude Platform on AWS, of these two.